Halfway through a support chat, an online furniture store's backend learns that deliveries are delayed. The developer's code rewrites the system prompt of the Claude API agent to include the news, and prompt cache hits disappear on the next request.

Editing the system prompt mid-session invalidates the prompt cache, which depends on the opening part of the request, the prefix, still matching. On models that support mid-conversation system messages, the agent can leave the original prompt alone and append a message with the `system` role to `messages[]`:

```json
{"role": "system", "content": "Deliveries are delayed this week. Mention this when discussing orders."}
```

No beta header is required. Because the new instruction is added at the end, the cached prefix stays intact. For a model without this support, the fallback is a `<system-reminder>` text block placed in the user turn.